**Q: Once I finish the intake for a new ip-legal matter, it becomes my active matter automatically, yes?**

No. The matter-workspace skill in the ip-legal plugin of Anthropic's claude-for-legal repository tells Claude not to auto-switch to a newly created matter. After the intake for `new <slug>`, Claude is instructed to write `matter.md` from the skill's template, seed `history.md` with a single "Opened" entry, and create an empty `notes.md`, all in `matters/<slug>/`. It is then told to ask whether you want to switch to the new matter with this command, where the slug is the matter's short name:

```
/ip-legal:matter-workspace switch <slug>
```